The Claude marketplace page for the Mercury plugin, which connects a Mercury account to Claude, ends with a caution about trust: "Only use plugins from developers you trust." The page explains that Anthropic does not control which tools developers make available. It adds that Anthropic cannot verify that those tools will work as intended or that they won't change.